Two questions settle whether a fast mode setting survives a migration to `claude-fable-5-2` or `claude-mythos-5-2`. Is it part of a Claude Managed Agents configuration? Is the destination model missing from the "Availability of fast mode" list? A yes to either one means that `speed: "fast"` has to be removed as part of the move to Claude Fable 5.2 or Claude Mythos 5.2.